**Q: I'm picking up an international hiring project from a colleague who used Claude's employment-legal plugin, and I'd love a quick read on where things stand overall. Does the tracker record that anywhere, or do I have to go through every task?**

Five top-level fields give you that overview. In Anthropic's claude-for-legal repository, the employment-legal plugin's international-expansion skill defines them in its YAML expansion tracker:

```yaml
strategic_commitment: [testing / long-term]
eor_or_entity: [EOR / entity / undecided]
outside_counsel_engaged: [true / false]
pe_risk_flagged: [true / false]
last_updated: [ISO date]
```

`strategic_commitment` is either testing or long-term. `eor_or_entity` records the hiring structure as EOR (employer of record), entity or undecided. Two booleans show whether outside counsel has been engaged and whether PE risk, meaning permanent establishment risk, has been flagged. `last_updated` holds an ISO date. The individual tasks sit below these fields, under `open_items`.